`ZOOM_CLIENT_ID` and `ZOOM_CLIENT_SECRET` are the two environment variables marked as required for Zoom WebSockets integrations in the websockets skill of the partner-built Zoom plugin for Claude (repository anthropics/knowledge-work-plugins). `ZOOM_CLIENT_ID` is the OAuth app identity for WebSocket subscriptions, and `ZOOM_CLIENT_SECRET` is the OAuth app secret. Both values come from the same place: Zoom Marketplace -> OAuth app -> App Credentials.

```
ZOOM_CLIENT_ID
ZOOM_CLIENT_SECRET
```